**The text watermark and sampling parameters in the OpenAI SDK compatibility layer**

The text watermark might be missing from text generated through the Claude API's OpenAI SDK compatibility layer, the feature that lets official OpenAI SDKs call Claude models, when sampling parameters are changed. This depends on the model, and it concerns requests that set `temperature` or `top_p` to a value other than the Claude API's default. A developer who relies on the watermark should omit both parameters from the request.